Holding a key that isn't scoped to one workspace changes how a Go program initializes its Claude API client: the workspace id has to travel as a header. The Go SDK takes that header as a client option when the client is created.

```go
client := anthropic.NewClient(
    option.WithHeader("anthropic-workspace-id", "wrkspc_..."),
)
```

The real workspace id replaces `"wrkspc_..."`, and the header that carries it is named `anthropic-workspace-id`.